Following a reference from the keyboard in Claude Docs takes one combination, whether the reference is a link or a mention of another doc or a doc tab (one of a doc's tabs). A mention must be selected first. The keys are Alt+Enter on Windows and Option+Return on Mac. Making the link in the first place uses a different shortcut, Ctrl+K for Windows and Cmd+K for Mac.